**The Dropbox Plugin for Claude: Purpose and Scope**

The Dropbox plugin for Claude, listed in the Claude plugin marketplace, links Claude to a person's Dropbox account. Once the two are connected, the user can find, inspect, organize, share and clean up Dropbox content from within Claude. The user can also save content that Claude generates and create sharing links, all without switching to another tool.

Access follows the rules already set in Dropbox. According to the plugin's marketplace listing, it respects the user's existing Dropbox permissions, and Claude works only with files that the user can already access. The reach of the plugin is therefore tied to the reach of the connected account.

Work with the plugin often begins with locating something. Files and folders can be searched in four ways: by name, by keyword, by type or by location. The plugin can also browse metadata, meaning descriptive information about a file or folder as distinct from its contents.

After a file is found, Claude can read its content and summarize it. The listing limits this ability to supported file content, so it is not a promise that every file can be read. Content also moves in the other direction: generated content and outputs can be saved directly back to Dropbox. Taken together, these features let a user locate a document, have Claude summarize it and store the result in the same Dropbox account, all from Claude.